The tool search tool on Claude Platform searches four parts of each tool definition in a developer's catalog: the tool's name, the tool's description, the names of its arguments, and the descriptions of those arguments. On Claude 4.5 and later models, Claude uses this search to find tools that were not loaded into its context up front. For a `get_weather` tool, the searchable text includes the name itself, a description such as "Get the weather at a specific location", and argument names like `location` and `unit`.